Wen's nightly export script tries to walk through a long list of Claude Tag Bundle credentials by counting: `page=1`, `page=2`, `page=3`. That habit comes from another API, and it does not match how this one pages.

List Bundle Credentials, a beta organization endpoint of the Claude API, uses cursors. The optional `page` query parameter takes an opaque string copied from a previous response's `next_page` field, not a page number. Wen sends the first request without `page`, reads `next_page` from the JSON, and passes that value in the next call:

```bash
curl "https://api.anthropic.com/v1/organizations/claude_tag/bundles/$BUNDLE_ID/credentials?page=$NEXT_PAGE" \
    -H 'anthropic-version: 2026-10-21' \
    -H 'anthropic-beta: experimental-claude-tag-2026-10-21' \
    -H "Authorization: Bearer $ANTHROPIC_API_KEY"
```

Here `$NEXT_PAGE` holds the cursor from the prior response. The loop ends when `next_page` is null, which marks the last page.